An agency maintains several client sites written over many years. One runs on an older jQuery codebase, two use React, and an internal tool is built on Microsoft's web stack. The agency's lead engineer does not want a separate helper for each project and asks whether one Claude plugin for DevExtreme covers them all.

The Dx Devextreme plugin from DevExpress covers five targets: Angular, React, Vue, jQuery and ASP.NET Core Controls. The agency's jQuery site, its React projects and an ASP.NET Core tool all fall within that list, and so would any Angular or Vue work. Individual skills in the plugin, such as devextreme-button and devextreme-datagrid, name the same five targets in their descriptions.